A technical writer at a hardware company sees that everyone says "workspace" in templates and on calls, yet no glossary lists the word. He wonders how firmly generated brand guidelines should treat it as house vocabulary.

Brand Voice, a Tribe AI plugin for Claude Cowork, rates its Terminology section with three rules from its confidence scoring guide. High means terms are explicitly listed in a style guide or glossary. Medium means terms are used consistently in templates and calls, which the guide calls pattern-based. Low means terms are observed in a single document or inferred from brand personality.

Consistent use without a written entry makes the writer's term Medium. Listing it explicitly in the company's style guide or glossary is what meets the criterion for High.